Claude Fable 5 is a model from Anthropic, identified by the model ID `claude-fable-5`. It is a Mythos-class model, and Anthropic says that it made the model safe for general use. When Anthropic announced Claude Fable 5, it described the model as the most capable one it had opened to all customers. The announcement also covered Claude Mythos 5, which goes to Project Glasswing participants.